An engineer at a logistics firm maintains an internal wiki for a warehouse assistant that answers pickers' questions about stock locations. The wiki's cost entry holds notes copied from a colleague's chat messages, and the finance team wants it to cite official AWS documentation instead.

The assistant calls Claude on Amazon Bedrock through `bedrock-runtime`, the Bedrock endpoint for the `InvokeModel` and `Converse` APIs. AWS's pricing documentation for Amazon Bedrock is the Bedrock pricing guide, found at https://docs.aws.amazon.com/bedrock/latest/userguide/bedrock-pricing.html. It fits the finance team's request because it is AWS's own documentation on the subject, so the engineer can put that link in the wiki entry in place of the chat notes. The guide is a separate resource from the Amazon Bedrock pricing page, which lives at https://aws.amazon.com/bedrock/pricing/, and the entry can list both addresses.